When code that Claude Science runs in the virtual machine on your computer needs another website, such as one hosting a dataset, that site has to be added first and a new chat started afterward. This takes version 19.9903.1 or later of the Claude desktop app. You add it yourself under **Settings > Capabilities**, except on Team and Enterprise plans, where the job belongs to an Owner in **Organization settings > Capabilities**.